**Opening Claude in the sidebar, an editor tab or terminal mode**

By default, Claude Code in VS Code opens as a chat panel in an editor tab. Moving it to the sidebar is a matter of changing `claudeCode.preferredLocation` from `panel`, the editor tab value, to `sidebar`. People who would rather skip the chat panel and work in terminal mode use a different option of the extension: they change `claudeCode.useTerminal` from `false` to `true`.